A recruiting firm's developer, Sunniva, uses Claude Managed Agents from Java. She wants to tune how much effort the model spends on an agent's tasks, she would like sessions to begin with their opening events supplied, and she wants thread output to stream in small increments.

Version 2.50.0 of the Anthropic Java SDK, released on 2026-07-22, added support for three Managed Agents features that line up with her list: model effort, initial session events and threads delta streaming.

Sunniva's project is on 2.47.0, which had already added Managed Agents event delta streaming on 2026-06-30. That earlier feature is easy to mistake for the one she wants, but delta streaming for threads was listed separately in 2.50.0. She should raise her dependency to 2.50.0 or later.